Live output and message accumulation finish the same way in Go. A program that prints Claude's text deltas and a program that builds the final message have different loop bodies, yet in the Claude API Go SDK both ask the stream for its error immediately after the closing brace of `for stream.Next()`. The method that they call for this is `stream.Err()`.

```go
message := anthropic.Message{}
for stream.Next() {
    if err := message.Accumulate(stream.Current()); err != nil { log.Fatal(err) }
}
if err := stream.Err(); err != nil {
    log.Fatal(err)
}
```